**Import or a full `settings` object: adopting existing Claude Tag configuration**

Importing and writing out `settings` in full are the two safe routes for moving a Slack channel or workspace that Claude Tag already has set up into Terraform. An import keeps the stored values. With the second route, you list every setting you want to keep in the resource's `settings`. If you take neither, the first apply clears whatever stored settings `settings` omits. You can't restore them, and their loss can turn Claude on or off. This applies to the Claude Tag API beta, available to Claude Enterprise organizations only.